# Worked Example: A Two-Host Podcast in Zoom Immersive Mode

A podcast layout is one of the use cases that the Zoom plugin's guide lists for immersive mode in the Zoom Apps SDK Layers API, alongside talk shows, classrooms, game shows and branded meetings. The mode hands the entire meeting video area to the app, which positions video, adds backgrounds and overlays web content. The plugin, in Anthropic's knowledge-work-plugins repository, demonstrates this with a `PodcastLayout` class:

```javascript
async start() {
  await zoomSdk.runRenderingContext({ view: 'immersive', defaultCutout: 'person' });
  this.active = true;
  await this.drawBackground();

  const { participants } = await zoomSdk.getMeetingParticipants();
  await this.layoutParticipants(participants);

  zoomSdk.addEventListener('onParticipantChange', async () => {
    const { participants } = await zoomSdk.getMeetingParticipants();
    await this.layoutParticipants(participants);
  });
}

async stop() {
  await zoomSdk.closeRenderingContext();
  this.active = false;
}
```

The `drawBackground()` method paints a gradient on a 1280x720 canvas and draws it at `zIndex: 0`, behind the hosts. Next, `layoutParticipants()` centers a lone host at `x: 340` with `width: 600`, or sets two hosts side by side at `x: 40` and `x: 660` with `width: 580`. Hosts use `zIndex: 1`. The guide's separate webview example uses `zIndex: 2`, above everything. Whenever `onParticipantChange` fires, the class fetches the list again and redraws.

The hosts appear with the `"person"` cutout, which removes the background with AI (v5.9.3+). Five other cutout shapes exist. The rounded `"rectangle"` needs v5.11.0+, while `"standard"` (full uncropped video), `"circle"`, `"square"` and `"verticalRectangle"` need v5.11.3+. The guide states that all shapes have 30px rounded corners except `"standard"`, which is squared.